**If a request just doesn't mention `workflows` at all, what state does a `multiagent_20261001` agent end up in? Claude Managed Agents, beta.**

It depends on which request omits it. `workflows` controls dynamic workflows, the agent's ability to start workflow runs.

- Creating an agent of the `multiagent_20261001` type without `workflows`: enabled.
- Switching an existing agent to that type without `workflows`: enabled.
- A later update to an agent whose workflows were disabled, sent without `workflows`: still off.

Suppose you set `workflows: {"type": "disabled"}` and next week update only the system prompt. Workflows remain disabled. Omitting the field is different from sending `workflows: null`, which enables workflows in an update. If you want them off from the first moment, include the disabled value in the create or switch request.